**Checking which settings actually apply across our linked organizations**

*Claude Enterprise, one parent with several orgs under it. I want to fetch the settings in force through the Compliance API, and Security posture too. Scope?*

Select `read:compliance_org_data` on the Compliance Access Key. It reads the effective settings in force for organizations under the parent organization. It also reads an organization's Security posture, meaning the current results of most of its security controls, along with the attestations that the response shows.

One detail needs a second scope. The identity of whoever made an attestation, given as a user ID where the endpoint returns it, is readable only when the key holds `read:compliance_user_data` as well. Decide whether you need that ID before creating the key, because scopes can't change afterward.